Saving the first output file of a Claude Managed Agents (beta) session to local disk takes two calls in the Python SDK, given a `client` and a `session`:

```python
files = client.beta.files.list(scope_id=session.id, betas=["managed-agents-2026-04-01"])
if files.data:
    client.files.download(files.data[0].id).write_to_file("/tmp/output.txt")
```

The two calls sit in different namespaces. Narrowing the list to one session by `scope_id` needs the `managed-agents-2026-04-01` beta header, so that request uses `client.beta.files.list` with `betas` set. Fetching the content by file ID uses `client.files.download`, and `write_to_file` stores it at the given path.